**Cloud Application Administrator**, **Application Administrator**, and **Global Administrator** are the Microsoft Entra roles that qualify a person to prepare the Microsoft 365 connector for Claude Desktop in Claude for Government. Someone holding one of them in the agency's Entra tenant registers the connector's application and approves its Microsoft Graph permissions for the whole tenant. Any one of the three roles is enough.